An engineer at a freight-quoting company plans to swap in Claude Opus 5.6 next sprint and has budgeted ten minutes for changing the model name. The company's organization already uses zero data retention on Claude Platform.

One check belongs before the swap. Claude Opus 5.6 (`claude-opus-5-6`) requires 30-day data retention unless the organization is eligible to use this model with zero data retention. On the Claude API, a request that does not meet the requirement returns a 400 error, so the new model name alone could leave the quoting feature failing.

The engineer should read the model-specific data retention requirements first and confirm whether the organization is eligible. The same check applies to any team that calls Claude Opus 5.6 through a cloud platform.